A staff engineer building a code-search assistant is skeptical of benchmarks run on news articles. He asks whether anyone has tested adding notes to chunks on actual source code, and what happened.

The Claude Cookbook guide "Enhancing RAG with contextual retrieval," published September 13, 2024, ran that test. Its knowledge base is 9 codebases, already split into chunks by a basic character-splitting mechanism, and its evaluation set holds 248 queries, each with a "golden chunk" that retrieval should find. Performance was scored with Pass@k, which checks whether the golden item is among the first k results. On this dataset, Contextual Embeddings, which add context to each chunk before embedding, lifted Pass@10 from about 87% to about 95%. He can inspect the chunks in `data/codebase_chunks.json` and the queries in `data/evaluation_set.jsonl`.